**Calling List Users with curl (Claude API)**

List Users, the Claude API endpoint `GET /v1/organizations/users`, can be called from a shell with curl to list an organization's members. The command below sends the API key, read from the `ANTHROPIC_API_KEY` environment variable, as a Bearer token in the `Authorization` header. It also sets `anthropic-version`, an optional header for this endpoint, to `2026-10-21`.

```bash
curl https://api.anthropic.com/v1/organizations/users \
    -H 'anthropic-version: 2026-10-21' \
    -H "Authorization: Bearer $ANTHROPIC_API_KEY"
```